**Decision guide: web tools and approvals for a Claude Managed Agents toolset (Ruby SDK)**

An agent in Claude Managed Agents receives the agent toolset through a `tools` entry whose type is `agent_toolset_20260401`. Writing that entry for `client.beta.agents.create`, in the Ruby SDK's beta namespace, raises three questions.

*Does the job need the web?* `web_fetch` and `web_search` each have an `enabled` switch under `configs`. Turn one to `true` only if the job, as it was described, requires the web. An agent meant for general-purpose or open-ended work leaves both at `false`. If you are building it for someone else, tell them how to switch the tools on.

*Can your application answer a paused call?* The permission policy in `default_config` below is `auto`. Under it a tool call may stop and wait for your approval, and the loop that reads the session's event stream is where the answer gets sent.

*Is a person watching?* For an unattended run, reply `deny`. Replying `allow` to each and every pause is never acceptable.

```ruby
tools = [
  {
    type: "agent_toolset_20260401",
    default_config: {permission_policy: {type: "auto"}},
    configs: [
      {name: "web_fetch", enabled: false},
      {name: "web_search", enabled: false}
    ]
  }
]
```

| Situation | Choice |
|---|---|
| Job described as needing web search | `{name: "web_search", enabled: true}` |
| Open-ended or general assistant | Both web tools disabled |
| Paused call, person available | Ask them, or apply your own rule |
| Paused call, nobody watching | `deny` |